Omar builds an internal dashboard that groups his organization's Claude Platform setup by team workspace. His grouping code crashes on a few newly created notification targets because they have no workspace value at all.

He is reading `platform_webhook_endpoint_created` activities from the Claude Compliance API activity feed (`GET /v1/compliance/activities`), which record that a webhook endpoint was created. In these activities, `workspace_id` is the tagged ID of the workspace the endpoint belongs to, for example "wrkspc_01HX...". The field is optional. It is omitted when no workspace was recorded, which is the case for an organization webhook endpoint, since such an endpoint belongs to the organization rather than to a workspace.

Omar's fix is to treat a missing `workspace_id` as a normal case and put those endpoints in a separate group without a workspace, identified by their `webhook_endpoint_id`.